**After my stock-checking bot replies, the user types a second question. Do I start a fresh `messages` list and copy Claude's reasoning into the system prompt?**

No. In a Claude API agent that uses tools and thinking, keep one `messages` list for the whole conversation. Append the new question as a user message and run the same tool loop again. Because the loop stored every earlier response whole, the thinking blocks (Claude's reasoning) are already in that history, and no other code has to change. In the Python SDK:

```python
messages.append({"role": "user", "content": "How about MUG-9? Can both share one order?"})
response = client.messages.create(
    model="claude-opus-5-6",
    max_tokens=16000,
    thinking={"type": "adaptive", "display": "summarized"},
    system=SYSTEM,
    tools=[get_record],
    messages=messages,
)
```

Keep `SYSTEM` and the `get_record` tool definition as they were, and leave the earlier entries untouched.